**Q: We're replacing our GitHub token. I believed a repo's token is fixed once a Managed Agents session is created, so do I need a new session?**

No, you can rotate it on the existing session. In Claude Managed Agents a mounted GitHub repository is a session resource, and updating that resource sets a new authorization token. With the Java SDK's beta API, look up the resource ID first and then send the update:

```java
import com.anthropic.models.beta.sessions.resources.ResourceUpdateParams;

var listed = client.beta().sessions().resources().list(session.id());
var repoResourceId = listed.data().get(0).asGitHubRepository().id();

client.beta().sessions().resources().update(repoResourceId, ResourceUpdateParams.builder()
    .sessionId(session.id())
    .authorizationToken("ghp_your_new_github_token")
    .build());
```

The lookup here assumes the repository is the first listed entry. The new token goes in `.authorizationToken(...)`, the same method name used when the repository was first mounted.